**Full output was requested, but the short view keeps appearing**

Osei, a QA engineer, set `"verbose": true` for Claude Code, yet each session opens with a stripped-down transcript. Then he finds this in a settings file:

```json
{
  "viewMode": "focus"
}
```

That key explains it. Claude Code's `viewMode` setting chooses the starting transcript view and can go in any settings file: user, project, local or managed. Once set, it overrides both the `verbose` setting and the sticky `/focus` selection. It is unset by default, and in that case the `verbose` setting and the last `/focus` choice apply.

For today's debugging, Osei starts Claude Code with the `--verbose` flag, which takes precedence over the `viewMode` and `verbose` keys for one session. For a lasting change, he can set `viewMode` to `"verbose"`, which starts sessions with full tool output.